Glean Model Hub and Glean Intelligence are two parts of Glean, a context platform for enterprise AI sold through the Claude Marketplace. According to Glean's listing, Model Hub provides access to Claude models. Glean Intelligence matches tasks to models based on performance and cost, and it also gives teams visibility into their AI usage.